# Lesson: the tool list and the tool choice are checked separately

An agent that operates a desktop through the Claude API sends two tool-related settings: which tools exist, and how Claude may choose among them. A model can reject either one with a 400 `invalid_request_error`, and the fixes are independent.

## Which tools exist

Computer use tools carry a version in their type name, and each model accepts only some versions. Claude Opus 5.5 on the Claude API, for instance, turns down `computer_20251124` with a message beginning `'claude-opus-5-5' does not support tool types: computer_20251124.` Attaching the beta header for that version makes no difference.

One remedy is the computer use toolset. Where the model supports it, `computer_toolset_20260801` replaces `computer_20251124` or `computer_20250124`, and the remaining migration changes follow. The other remedy is an earlier tool version, provided that one is listed for the model and platform in use.

## How Claude chooses

Suppose the agent also has a custom tool, `log_step`, and forces it with:

```json
{"tool_choice": {"type": "tool", "name": "log_step"}}
```

On a model that doesn't support forced tool use, this is rejected, as is `{"type": "any"}`. Such a model takes only `auto` or `none`. With `auto`, the agent can regain what it relied on in two ways. A `user` message that requests `log_step` steers Claude toward the tool, and the agent's code then checks whether the call was made. Strict tool use keeps the inputs to `log_step` valid against the tool's schema.

## Check your understanding

An agent switches to `computer_toolset_20260801` and then sees `tool_choice: type "tool" and "any" are not supported for this model.` The tool type is no longer the complaint. The forced choice has to become `auto`.